Who answers when a customer does the reviewing from a bucket of their own? In Enterprise Frontier Safeguards (EFS) on Claude Platform, the customer does. A platform can run into this as a 403 error on its own attempt to respond. With the review happening in the customer's bucket, the fix is to step back and let that customer respond to the Safety Case.